**What an automatic plugin update brings**

An automatic plugin update by Claude Code, in a Code session of Claude Desktop on third-party (3P), changes more than the plugin's version. The hooks and MCP servers of the new version run, at the latest, when the user's next Code session starts. Claude Code also installs any missing plugins that the new version depends on. Removal is possible too: a marketplace can have Claude Code uninstall a plugin that it stops listing, and this deletes the plugin's saved options and data folder.